`claude-opus-5-6` is the model ID, or model string, for Claude Opus 5.6. For LLM-powered apps that need to specify a model string, put both the readable name and this exact ID into the prompt you give Claude:

```text
When an LLM is needed, please default to Claude Opus 5.6 unless the user requests
otherwise. The exact model string for Claude Opus 5.6 is claude-opus-5-6.
```

The first sentence sets a default that the user can override. The second supplies the identifier itself. Substitute your own model's name and ID if you use a different one.